A plant nursery's stock checker is written in TypeScript. It needs to keep Claude on a short list of grower websites, and the developer isn't sure where the check goes or which package path holds the types.

The browser toolset in the TypeScript SDK (in beta) takes a `urlPolicy` option, a function that the SDK calls before the driver's `navigate` runs. Both `BetaURLContext` and `ToolError` come from `@anthropic-ai/sdk/helpers/beta/toolsets`.

```typescript
import { type BetaURLContext, ToolError } from "@anthropic-ai/sdk/helpers/beta/toolsets";

function urlPolicy(ctx: BetaURLContext, url: string): void {
  if (!isAllowed(url)) {
    throw new ToolError(`blocked: ${url} is not on an allowed host`);
  }
}

const browser = new MyBrowser(backend, { urlPolicy });
```

`isAllowed` is the developer's own boolean test, `MyBrowser` extends `BetaAbstractBrowserToolset20260801`, and `backend` operates the browser. Returning nothing allows the URL. Throwing `ToolError` stops `navigate`, and Claude reads the message. Only `navigate` URLs are checked, so the function isn't a network control.